A real-estate listing agent running on Claude Sonnet 5.5 gets a "tell the user what you're doing" nudge whenever it has been silent for a few tool calls. The developer has set no upper limit, reasoning that more nudges can't hurt on a long job.

These reminders need a cap. Claude Sonnet 5.5 can read frequent text after tool results as a prompt injection, that is, as an instruction planted by someone other than the developer or user. If the turn stays quiet, stop after two or three reminders.

Anthropic's beta Python pattern on the Claude API enforces this with a counter. The reminder is a turn-scoped system message, which lasts until the next user message:

```python
MAX_REMINDERS = 3
if quiet_steps >= QUIET_LIMIT and reminders < MAX_REMINDERS:
    messages.append(
        {"role": "system", "content": REMINDER, "clear_at": "next_user_message"}
    )
    quiet_steps = 0
    reminders += 1
```

`reminders` returns to 0 once Claude shows the user something.